Vineyard managers chat with a harvest advisor on Claude Opus 5.5 all season. Today's conditions are always relevant, but the multi-day outlook should appear only when the manager opens harvest planning. The developer keeps two tool lists and swaps them, losing the prompt cache each time.

With mid-conversation tool changes (beta), one list can hold both visible and hidden tools:

```python
tools = [
    {"name": "get_weather", "description": "Get weather",
     "input_schema": {"type": "object", "properties": {"city": {"type": "string"}}}},
    {"name": "get_forecast", "description": "Get 5-day forecast",
     "input_schema": {"type": "object", "properties": {"city": {"type": "string"}}},
     "defer_loading": True},
]
```

`get_weather` is an ordinary declaration. `get_forecast` is deferred: known to the request, but kept out of the model's context until a `tool_addition` block, sent in a system message appended to `messages[]`, surfaces it. The request carries the header `inline-tools-2026-09-15` or `mid-conversation-tool-changes-2026-07-01` (the only one on Bedrock Mantle and Vertex). Claude Sonnet 5 lacks this feature.